**Who builds on Lovable: four kinds of user compared**

Lovable is a platform where people create software by describing it in conversation. Anthropic's customer case study says that it serves non-technical founders, teams of all sizes and large enterprises, and its examples differ in who is building and for what purpose.

| Builder | Setting | What the case study reports |
|---|---|---|
| Alan, a non-technical founder | Healthcare staffing | He built an AI-powered staffing platform in five months that was generating a million dollars in revenue. |
| A team in Portugal | Multiple weather emergencies | The team stood up a coordination platform to respond quickly. |
| Doctors Without Borders staff | The Amazon jungle | They run scheduling and inventory on software that they built and adjust themselves. |
| Large enterprises | Corporate use | Microsoft, Uber, HubSpot and Zendesk are named as customers. |

Only Alan's example is described through a build time and a revenue figure. He set out to fix healthcare staffing, and the result was a revenue-generating platform. The Portuguese team's project is characterized by its purpose, a fast response to emergencies. In the Doctors Without Borders example, the people who use the software for their operations are also the ones who change it as they go.

These cases are a few among many. The case study reported more than 50 million projects built on Lovable, with over 200,000 added per day, and more than 600 million monthly visits to the apps made there.